**I'm new to Claude and can't find where to add the Small Business plugin. Could someone walk me through it?**

With a Pro, Max, Ultra, Team or Enterprise plan, you can do this in Claude on the web or in the Claude desktop app:

1. Open Claude and select Customize in the left sidebar, then Plugins.
2. Open Discover.
3. Select Small Business, then Add.
4. Connect your tools when asked.

Once the Small Business plugin is added, all of its skills are available to you. A skill is a set of instructions for a specific task, such as `inbox-manager` for sorting email or `/close-month` for closing the books, and you don't have to add them one at a time.